Next sprint, a warehouse-software team plans to give its Claude-based stock assistant a new tool for looking up shelf locations. The developer expects better answers but worries that questions which work today could get worse, and he has no number for today's quality.

This is the typical moment to build an eval, meaning a set of example inputs, a way to run the app against each, and a way to grade each output. Evals for Claude apps are usually built just before a change, to find out whether the change helped. Adding a tool is one such change; migrating to a new model and rewriting a prompt are two others.

He can start with the claude-api skill's command and name the feature as its argument:

```
/claude-api build-eval answers to stock questions
```

Grades for the assistant with and without the tool then show whether the addition helped.